Four points lie on one circle exactly when opposite angles sum to π, cyclic quadrilaterals produce equal angles, and a tangent-chord angle matches the inscribed angle; these facts drive angle chasing. When a figure holds two directly similar triangles, a rotation combined with scaling about some fixed point carries one to the other, and that point is often on a circle already drawn. The solver heuristics of Anthropic's math-olympiad plugin call this second tool spiral similarity and list both among their geometry moves.